A wedding seating-chart solver running on Claude Opus 4.5 counts the guests and the family feuds, then computes how many tokens of reasoning to allow. The developer is tired of retuning that formula.

The formula exists because Claude Opus 4.5 uses extended thinking, the manual mode found on earlier Claude models, in which the caller sets `budget_tokens`. The current lineup uses adaptive thinking instead: the model decides how much to think, and the developer steers it with the effort parameter.

Adaptive thinking is always on for Claude Fable 5.2, Claude Opus 5.6 and Claude Sonnet 5.6. Claude Haiku 5.5 also uses adaptive thinking, without the "always on" label. Moving the solver to Claude Opus 5.6, the recommended replacement for the deprecated Opus 4.5, turns the job from calculating a token count into choosing an effort level.